A Go or C# developer looking for organization management in Anthropic's SDK finds it under a capitalized name, `client.Organization`. In Java and Rust the same group is written with parentheses, `client.organization()`, and PHP code reaches it with `$client->organization`. From a terminal, the `ant` CLI offers the commands under `ant organization`. All of these lead to the endpoints of Claude Platform's Admin API, whose base SDK namespace is `client.organization`.